Policy-starter, a skill in the ai-governance-legal plugin of Anthropic's claude-for-legal repository, instructs Claude to search the web for the most recent published model AI policies and guidance before it drafts. Which ones to look for comes from the `## Regulatory footprint` heading of the practice profile, the team's `CLAUDE.md` configuration file. The instruction reads: "Don't hardcode US sources for a global user." If the footprint is empty or still shows `[PLACEHOLDER]`, Claude is to ask which jurisdiction or jurisdictions the organization operates in.